**Q: After a long debugging run, Claude Code auto-compacted and forgot a warning I wanted fixed next. Why do automatic summaries go wrong like that?**

Anthropic says it has often found that bad compacts can happen when the model can't predict where your work is heading. Its April 2026 session management guide describes this case: autocompact, the automatic summarizing of a session, fires after long debugging, and you then ask "now fix that other warning we saw in bar.ts." The session centered on debugging, so that warning might have been dropped.

The guide adds that context rot, the decline in performance as context grows, leaves the model at its least intelligent point when compacting. The one-million-token context gives you more time to run `/compact` proactively with a description of what you want to do.